**Combining a progress update with the next result**

A progress update sitting in the last `user` message, after Claude's response was left out of `messages`, gets replaced when the same async tool call produces a new result. The replacement holds the output of both and takes the new result's `status`, running or final. Skipping the merge loses the update's output. Phrases like "so far" may remain, because the Claude API tells Claude a late result's `status`.

```json
{
  "type": "tool_result",
  "tool_use_id": "toolu_01",
  "content": "Job 12: 120 of 228 tests done so far. FAILED test_login. Now 200 of 228 done, still running.",
  "status": "running"
}
```